**The `--desktop` flag of the Claude Code CLI**

`claude --desktop`, run in a shell, opens the Claude Desktop app on the current directory without starting a terminal session.

```bash
claude --desktop
```

The flag requires Claude Code v2.1.285 or later. It also has the same requirements as `/desktop`, the in-session command that moves a CLI session into the app. For example, it works on macOS, Windows, and Linux outside WSL, and it isn't available on a third-party provider or in a Claude apps gateway session.